**Are there known input/output pairs I can use to test my MCP client's header encoder?**

Yes. In MCP Streamable HTTP (protocol version 2026-07-28), tool parameters annotated with `x-mcp-header` are copied into `Mcp-Param-{Name}` headers, either plain or as Base64 of the UTF-8 text between `=?base64?` and `?=`. These four inputs cover common cases:

1. `"us-west1"` is plain ASCII and stays unchanged.
2. `"Hello, 世界"` contains non-ASCII characters.
3. `" padded "` has leading and trailing spaces.
4. `"line1\nline2"` contains a newline.

The expected headers, in the same order, are:

```text
Mcp-Param-Region: us-west1
Mcp-Param-Greeting: =?base64?SGVsbG8sIOS4lueVjA==?=
Mcp-Param-Text: =?base64?IHBhZGRlZCA=?=
Mcp-Param-Text: =?base64?bGluZTEKbGluZTI=?=
```

Only the first passes through unencoded; the other three can't be safely represented as plain ASCII header values.